Before you rely on "128 workflow agents and 128 other turns per server" in a capacity plan for self-hosted Claude Managed Agents, confirm the assumption behind it. The pair of numbers describes a server whose scheduler configuration is untouched in one respect. It covers agents launched by dynamic workflow runs (beta) and, separately, the remaining turns that the same server handles. The value to check is `scheduler.max_concurrent_turns`: the figures are stated for its default only.